`SELF_HOSTED_AGENT_PROXY_HOOK_MAX_BODY_BYTES` sets the most bytes of a request's body that the request hook is shown in Claude Code's self-hosted Agent Proxy. The default is 64 MiB. The environment variable takes a whole number of bytes, so a 1 MiB limit is written as `1048576`. One value is special: `0` shows the hook every body whole.

```bash
# Show the request hook at most 1 MiB of each body
export SELF_HOSTED_AGENT_PROXY_HOOK_MAX_BODY_BYTES=1048576
```